`.fallbacksOfFallbackParams(...)` lets a Claude Java SDK request name the models used for server-side refusal fallbacks, a beta feature. It takes a list of `BetaFallbackParam` objects, each built with a `.model(...)` call. The alternative, for code that doesn't name models, is `.fallbacksDefault()`. Both methods are on the beta `MessageCreateParams.builder()` from `com.anthropic.models.beta.messages`, and the feature's beta flag is added with `.addBeta(...)`.

```java
.fallbacksOfFallbackParams(List.of(
    BetaFallbackParam.builder().model(Model.CLAUDE_OPUS_4_8).build()))
.addBeta(AnthropicBeta.SERVER_SIDE_FALLBACK_2026_07_01)
```